**New instructions at the system level, mid-session**

Requirements sometimes shift after an agent has started working, and the new instruction belongs at the system level. Rewriting the agent's configured `system` value is not possible, because Claude Managed Agents (beta) holds it constant for as long as the session lasts. Appending to the guidance is possible if the session's model supports it. The event to send for that purpose is `system.message`.